A grey dot in the sidebar signals that a running task needs the user's attention. The indicator is useful when someone has left a market sizing analysis to research and format its deliverables, opened a new session from the sidebar and moved on to something else there. Both the dot and the option of starting another session during a run are part of Claude Cowork.